**How input properties reach a Ruby tool's code**

Suppose a Model Context Protocol (MCP) tool written in Ruby declares `latitude` and `longitude` in its `input_schema`. The Ruby MCP SDK (1.6.0 or higher, on Ruby 3.4 or higher) hands those values to the tool as keyword arguments with matching names, and the signature also includes `server_context: nil`. The receiving method belongs to the class, so it sits within a `class << self` block of the `MCP::Tool` subclass. Its name is `call`.

```ruby
class GetForecast < MCP::Tool
  class << self
    def call(latitude:, longitude:, server_context: nil)
      # tool logic goes here
    end
  end
end
```